`get_sample_audit` is a tool in the Website Auditor plugin, which is listed on the Claude marketplace and covers AI visibility and technical site audits. The tool returns a complete sample report in the exact shape that a real audit returns. It needs no API key and there is nothing to set up, so it serves as the way to try the plugin. Auditing your own site is a separate matter that requires a Website Auditor subscription.